Mixed, one-way and shared audio each have a virtual speaker callback in the Zoom Video SDK for Linux, with parameters matching those of the raw audio callbacks. Mixed audio uses `onVirtualSpeakerMixedAudioReceived(AudioRawData* data_)` and shared audio uses `onVirtualSpeakerSharedAudioReceived(AudioRawData* data_)`, where `AudioRawData` handles PCM audio data. The one-way callback, `onVirtualSpeakerOneWayAudioReceived`, also passes a user. The Zoom plugin's Linux API reference in anthropics/knowledge-work-plugins lists this trio inside `IZoomVideoSDKDelegate`. A raw callback and its virtual speaker counterpart look like this:

```cpp
virtual void onOneWayAudioRawDataReceived(AudioRawData* data_,
                                         IZoomVideoSDKUser* pUser) = 0;
virtual void onVirtualSpeakerOneWayAudioReceived(AudioRawData* data_,
                                                IZoomVideoSDKUser* pUser) = 0;
```